**`max_tokens` in a `models.settings` entry**

On a self-hosted Claude Managed Agents server, the `max_tokens` field of a `models.settings` entry gives the `max_tokens` value of each model call. It can't exceed the model's output limit. For a model that you add to the server's catalog, the default is `64000`. That default doesn't apply when the added model's ID is a known model's ID followed by a hyphen and more text.